Claude Sonnet 5.6 needs particular care when you want less adaptive thinking, meaning less of the reasoning that Claude chooses to do on each request on Claude Platform. Asking this model for a direct answer can lead to mistakes in multistep calculations. To lower its thinking, begin the conversation with the system prompt text provided in the Claude Sonnet 5.6 prompting guide.